**Limits on form and size in Claude's web fetch tool**

A fetch made with the Claude API's web fetch tool can fail because of the address itself or because of what the address returns.

**The address.** A malformed URL, or one whose scheme is not HTTP or HTTPS, is invalid tool input and yields `invalid_tool_input`. A URL longer than the 250-character maximum yields `url_too_long`.

**The content type.** Text, HTML and PDF are supported, and an unsupported type yields `unsupported_content_type`. Because support can expand without notice, an application should not depend on that error to keep other types out.

**The size of a PDF.** A retrieved PDF comes back in a document block whose `source` has `"type": "base64"`, `"media_type": "application/pdf"` and the encoded bytes in `data`. If the file would make the request exceed the PDF page or size limits, the result is `content_too_large` instead. PDFs and images already in the conversation count toward those limits, so removing them can let the fetch succeed. The `max_content_tokens` parameter, which truncates fetched content, applies to text and not to binary content such as PDFs.

**The size of other content.** A fetch can return something that isn't text, HTML or PDF, such as a ZIP file. When the API estimates that it won't fit in the remaining context window, the result can also be `content_too_large`. That check doesn't apply to fetches from dynamic filtering, in which Claude runs code to filter fetched content before it reaches the context window.